Ingrid maintains a shared Terraform module that reads a tunnel's certificates from Anthropic. One team using it wants the full list, another wants only a handful of entries, and she needs one setting that can serve both.

The `anthropic_beta_tunnel_certificates` data source in the Anthropic Terraform provider has an optional numeric argument, `max_items`, which sets the maximum number of items to fetch. For the team that wants a cap of five:

```hcl
data "anthropic_beta_tunnel_certificates" "sample" {
  tunnel_id = "tnl_..."
  max_items = 5
}
```

For the team that wants everything, there are two equivalent choices: leave `max_items` unset, or set it to 0. In both cases all items are fetched. Ingrid notes for her module's users that 0 means no limit here and does not produce an empty `items` list.